**Finding `organization_on_hold` in an error response**

A client that needs to detect `organization_on_hold` after calling the Claude API's beta Delete Skill endpoint has to parse the response body, since the HTTP status (400) is the same one used for `claude_code_key_creator_not_member`. In the body returned by `DELETE /v1/skills/{skill_id}`, such a code sits under `error`, then `details`, then `error_code`. Written as one path, the field to read is `error.details.error_code`.